**What do I search for to find raw-response code before moving to `anthropic` 1.x?**

*I remember somebody on the team bypassing the normal return values and working with raw responses, but I don't know the names involved.*

Three strings cover it in the `anthropic` Python SDK. `with_raw_response` locates the raw-response call sites, and each one is reviewed in a 0.x to 1.x upgrade. `LegacyAPIResponse` and `_legacy_response` locate type annotations and imports of a class that 1.x removed, so those references cannot stay.

```bash
rg -n -F 'with_raw_response'
rg -n -F 'LegacyAPIResponse'
rg -n -F '_legacy_response'
```

Run all three, because the first finds calls while the other two find annotations and imports, and these can live in different modules.